# Troubleshooting: `claude plugin update` says the plugin is already current

**Symptom.** The author of a Claude Code plugin has pushed new commits, but `claude plugin update` prints:

```
<name> is already at the latest version (<version>).
```

**Meaning.** Claude Code detects updates by comparing versions. It computes a version for each plugin it installs and records it in `installed_plugins.json` under `~/.claude/plugins/`. Both `claude plugin update` and background auto-update calculate the version again, and when the result equals the recorded value they leave the cached copy alone. The message tells you that the computed version hasn't moved, so the plugin's files on disk stay as they were.

**What to check.** Open the plugin's manifest, `plugin.json`. For a marketplace you added by source, and for any source type other than `command`, the manifest's `version` field takes priority. The `version` in the plugin's marketplace entry is consulted second, and a value derived from the source type is used only when both are absent. A manifest containing `"version": "1.0.0"` therefore produces the same version after one new commit or after a hundred.

**Fix.** The author has two options. They can change the version string, or they can remove `version` from the manifest and from the marketplace entry so that users follow commits.

**Exceptions.**

- An update that you start yourself can still retry an unfinished Node.js dependency install inside the existing cached copy, even though the version matched.
- A relative-path plugin in a marketplace you added from a local path loads in place. It reads its current source files at every session start, so its version string doesn't hold back your edits.